**Can I see what changed when Claude Code edits files through shell commands?**

*I always understood that if Claude modifies a file with a Bash command, there's no diff to look at, only whatever the command printed. Is that just how it is?*

That understanding predates Claude Code 2.1.269. Released on September 11, 2026, that version added a diff of the files a Bash command changed, and placed it in the Bash tool result. The condition is that the Bash tool is the one handling file edits. The setting that controls the feature is `bashEditDiffEnabled`, so that is the name to look for if you want to control whether these diffs appear in the Bash tool's results.